The usage and cost reports are where Claude API savings get confirmed, and the confirmation happens after cutover to the new configuration. It works only where the traffic is attributable to the workload, which a shared API key can prevent. Four conditions make the before/after comparison valid. Both sides are read from the same API. Both use the same bucket width. Both ends fall on bucket boundaries. Finally, `ending_at` is at or before a `data_refreshed_at` value that has already been seen.